**Briefing: Matching the First Reply to the Customer's Words**

**Subject.** The ticket-triage skill in the customer-support plugin of Anthropic's knowledge-work-plugins repository includes auto-response templates, which are draft first replies organized by ticket category. This briefing covers the Bug, How-to and Feature Request templates and the cues that select them.

**Cues.** The skill ties each category to a characteristic sentence. A customer who says "How do I make it work?" has a How-to question. One who says "I want it to work differently" has a Feature request. One who says "It used to work and now it doesn't" has a Bug. Claude is told to lean toward Bug when in doubt, since investigating is better than dismissing.

**Bug reply.** It recognizes the specific impact on the customer, states the priority at which the issue was logged, offers a workaround if one exists, and promises an update within the SLA timeframe, the expected response window.

**How-to reply.** It leads with a direct answer or a documentation link, walks through steps if the question is more complex, and invites follow-up questions.

**Feature Request reply.** It acknowledges why the capability would be valuable, says the idea has been documented and shared with the product team, and states "I can't commit to a specific timeline." An alternative is suggested if one exists.

**Timing.** How-to inquiries and feature requests both appear under P4 (Low), the bottom of four priority levels. P4 also covers cosmetic or UI issues that don't affect functionality and issues with simple, documented solutions. Its expectation is a response within 2 business days and resolution at normal pace.